**Who can see all files on a self-hosted Managed Agents server?**

*Self-hosted Claude Managed Agents, Files API enabled. Which identities have full file access?*

Two do: administrators and the server API key. Either one reaches every file on the server, no matter who uploaded it or which session it belongs to. File access on a self-hosted server is determined by role, and the other roles are narrower: someone with the `developer` or `user` role is limited to their own uploads plus the files of sessions that they can read. The Files API is in preview on self-hosted servers, so a request that uploads, lists, reads, downloads, or uses a file must carry the `self-hosted-files-2026-12-09` beta, or the server answers with a `400` error.